Dana, a freelance developer, is about to build three agent systems for a game studio, and she plans to make each one a fixed chain of handoffs. The first renames and tags a file in two steps. The second has art and story agents shaping a character together. The third revisits earlier level designs whenever playtests fail.

Anthropic's "Building Effective AI Agents" guide advises against sequential workflows, meaning predetermined chains of agent transitions, in three cases. They should be avoided when a process includes only a few stages that a single agent can accomplish effectively, when agents need to collaborate rather than hand off work, and when the workflow requires backtracking or iteration. Dana's tagging job fits the first case if one agent can do it well, the character work fits the second, and the level redesign fits the third.